A deal partner cares about only one investment this week, a distribution business, and wants a view of its AI openings. She wonders whether a tool designed for whole portfolios will work on a single company, and what it reads.

It will. Anthropic's `ai-readiness` skill, in the private-equity plugin of the anthropics/financial-services repository, still runs its scan when the user provides one company; it skips only the cross-portfolio ranking. Once connected to the materials, Claude pulls quarterly updates, board decks and financials for the portfolio or a subset of it. For each company it extracts five things: sector, revenue, headcount by function, the tech stack mentioned, and any AI or automation initiatives already in flight. For her distributor, those five items are pulled out and the company-level scan proceeds.